# Keep or remove: closing out a `caSecret` replacement on Helm

This reference applies to an MCP tunnel in Claude Enterprise, installed with Helm, where you supplied a certificate authority (CA) and its key. The value `certificates.caSecret` names the Kubernetes Secret that holds them. By the end of the "Replace your own CA" procedure, several items are left over, and they are handled in a fixed order.

**First, revocation.** After the tunnel passes a tool-call test, ask an Owner to revoke the old CA in the tunnel's **Certificates** list in claude.ai. The Owner identifies it by the old fingerprint that you recorded at the start. The same rule closes the procedure for a supplied server certificate. Revoking acts without delay: an install that still depends on the CA begins failing requests right then, and this lasts until an Owner adds the CA again or you replace it.

**Then, the Secrets, in each cluster.**

| Secret | Action |
| --- | --- |
| The old CA's Secret, whose name you recorded before changing `certificates.caSecret` | Delete |
| A new Secret that a repeated step created and that went unused | Delete |
| `mcp-tunnel` | Keep |
| The Secret that `certificates.caSecret` names now | Keep |

For example, suppose the records show the old name `tunnel-ca`. A first attempt created `tunnel-ca-2`, its certificate check failed, and the repeated step created `tunnel-ca-3`, which `certificates.caSecret` now names. After revocation, `tunnel-ca` and `tunnel-ca-2` are deleted, while `tunnel-ca-3` and `mcp-tunnel` remain. A tunnel with installs in two clusters needs this cleanup in both.